Away from his desk, Daniel steers a Claude Code session from a device connected through Remote Control. He tries to change models, types `claud-sonnet-5`, and gets the "is not a recognized model id" error straight back.

Claude Code checks model picks from a Remote Control device locally. A string passes only if it is a model alias, a model that Claude Code lists or that the user configured, or an ID beginning with `claude-`. Daniel's string is missing the "e" in `claude-`, so it fits none of these. The switch is refused without a request, and his session stays on its current model. Sending `claude-sonnet-5` corrects the typo.

Older versions behaved differently. Before v2.1.260, the check didn't cover Remote Control picks, so Claude Code applied the unrecognized string and the failure arrived on the next request instead.